**Code review: a Python script that audits and offboards user profiles**

The script checks Claude Platform user profiles, each representing one end customer, for restrictions and bans, and it deletes profiles of customers who have left. Five comments follow.

**Namespace.** The audit calls `client.beta.user_profiles`. Change it to `client.user_profiles`. Some releases of the beta namespace add a user profiles beta to the header unasked, which drops the enforcement fields. The TypeScript equivalent is `client.userProfiles`, and the CLI equivalent is `ant user-profiles`.

**Timestamp filter.** Skipping profiles whose `updated_at` is unchanged can miss actions, because enforcement changes don't reliably update it. Compare `enforcement_status` and `enforcement_actions` with the last values you saw.

**Default branch.** Unrecognized statuses currently fall through to `unrestricted`. They belong under `restricted`:

```python
known = {"unrestricted", "restricted", "banned"}
status = status if status in known else "restricted"
```

Apply the same idea to each action: an unknown `type` becomes `restriction`, an unknown `reason` becomes `unspecified`, and an unknown `action` becomes `null`.

**Workspace lookup.** Before deleting, the script reads only the first page of workspaces from the Admin API. Read all pages when matching `user_profile_id`. For Claude Platform on AWS, cover each AWS account and region in use.

**Retry handling.** After a server error on delete, retrying is correct, but the script logs a `404` from the retry as a failure. That `404` shows that the original delete went through.